Ten people is the most that can try a new Sign in with Claude app (beta) while it's in testing, the state in which every new app starts. To let any Claude user sign in, you publish the app for review. The cap of 10 is the size limit of the **Test users** list, which you edit in the Claude Console on the app's **Settings** tab.